A bug ticket titled "save button broken on vendor page" is half written at a beekeeping-supplies shop. Its developer tried to record a value on a security control in claude.ai, and the page turned the save down with a message about an attached note.

Nothing is broken. The Security posture page refuses to save an attestation (the value a member records on a control) on purpose when its message concerns the attestation's comment, because saving might delete a comment that is hidden from the person saving. If the message says the page no longer shows the comment for the organization, the developer should contact the Anthropic account team. If it says a comment couldn't be loaded, the first step is a reload. The page can also refuse saves for other causes, and those refusals come with different messages, so the ticket should quote what actually appeared.